Suppose a backlog holds a project that was set aside because it seemed beyond what prior models could handle. That project is a good opening assignment for Claude Fable 5. Let the model define the scope itself, raise its clarifying questions, and then do the work. Anthropic describes this approach to adoption as starting at the top of your difficulty range, and the teams with the best outcomes have pointed Claude Fable 5 at their hardest unsolved problems.